**Can Claude Code mess with the plugins in my Claude account? And how do I turn the syncing off?**

The sync can't alter your account. Plugin sync between your Claude account and Claude Code (v2.1.273 or later, signed in with your Claude account) goes in one direction only: it reads from the account and never changes anything in it. Your plugins in chat and Claude Cowork stay as you left them.

To stop plugins from syncing into Claude Code, set `syncClaudeAiPlugins` to `false` in your Claude Code settings. That setting is the way to keep the plugins you installed in Claude, and those your organization distributed to you, from syncing to your terminal.